**The Plugins page in Claude Desktop for Claude for Government**

**Plugins** is a sidebar item in Claude Desktop for Claude for Government, and its page holds two lists. **Your plugins** shows the plugins the user has installed. Below it is a list of plugins that administrators have made available to that user. Selecting **Show all** next to either list displays it in full. This layout applies to Claude Desktop 19.9903.0 and later; earlier versions show the administrators' plugins only after the user selects **Discover**.